No calendar event results from the meeting example in the Claude Agent SDK email agent demo, even though its config description reads "Extracts meeting details from emails and creates calendar events". For a confirmed request, the TypeScript handler first passes the formatted details to `context.notify(meetingInfo, { priority: "high" })`. It then makes the message easy to find with `context.addLabel(email.messageId, "meetings")` and marks it with `context.starEmail(email.messageId)`. Notifying, labeling and starring are the only actions of this listener (an event-triggered script), named Meeting Request Extractor.